Priya finishes a session in Claude Desktop and looks for a way to save the conversation for her manager, then tries to post a public link to what Claude produced. Neither works. Her employer's HIPAA-ready Claude Enterprise organization has applied the HIPAA configuration to Claude Code (local mode) and Claude Cowork (local mode).

That configuration removes the features that send session content out. Publishing and sharing artifacts, public links included, is unavailable. So are session transcript export from Claude Desktop, uploading files from a Claude Code session to a member's Claude account, feedback, bug reports, ratings and surveys, and crash and error reports to third-party tools. OpenTelemetry export to the organization's own monitoring tools does stay available, though Anthropic's Business Associate Agreement (BAA) does not cover it.